**Glossary: the vocabulary of Claude Managed Agents outcomes**

These terms apply to the outcomes feature of Claude Managed Agents, which is in beta.

**Outcome.** A definition of finished work attached to a session. It changes the session from conversation into work aimed at an artifact.

**`user.define_outcome`.** The event type that sets an outcome. Besides `type`, it carries a `description` string, a `rubric` and, optionally, `max_iterations`.

**Description.** The task text that the agent works toward, for example "Compile a dataset of the project's open-source dependencies".

**Rubric.** A required Markdown document of explicit criteria, each gradeable without reference to the others. It takes one of two shapes:

```python
inline_rubric = {"type": "text", "content": RUBRIC_MD}
stored_rubric = {"type": "file", "file_id": rubric.id}
```

The first embeds the Markdown in the event. The second points to a file uploaded earlier.

**Grader.** The evaluator that scores each iteration against the rubric. It is distinct from the agent and works in an independent context window. What it sends back to the agent is a set of gaps, reported per criterion.

**Iteration loop.** The iterate -> grade -> revise cycle that the harness drives. It continues until the artifact meets the rubric, the `max_iterations` limit is hit, or the work is interrupted.

**`max_iterations`.** An optional integer bounding the loop. Omitting it gives 3, and the largest permitted value is 20.

**`outcome_id` and `processed_at`.** Two values that the client does not choose. The server assigns them, and they appear when the `user.define_outcome` event is echoed back on the session's event stream.